Tomás is benchmarking a support-ticket agent. Some trials should let it keep notes that outlast the session, and others should not. His current setup declares every tool in every trial, which makes the "no notes" trials a poor control.

The feature in question is the Claude API memory tool, which lets an agent write to persistent external storage. The Python agent loop in the Claude Cookbook context engineering notebook adds the tool's spec only when a memory handler, the object that executes memory calls, is supplied:

```python
MEMORY_TOOL_SPEC = {"type": "memory_20250818", "name": "memory"}

tools = list(BASE_TOOLS)
if memory_handler is not None:
    tools.append(MEMORY_TOOL_SPEC)
```

`BASE_TOOLS` holds the tools that every run gets. Baseline runs, tool-result clearing runs and compaction runs pass no handler, so they never receive the memory tool. Tomás can gate the tool the same way and keep his control trials free of it.